The direct connection option takes PgBouncer out of the path between self-hosted Claude Managed Agents servers and their database, as one way of leaving transaction mode before upgrading to 0.20.0. Point the servers' connection string, which is `database.url` on Kubernetes, at the database itself. Make the edit in the files of both the old and the new release so that a rollback connects directly too. Then apply the change only to the release that is running now.